**Four component types compared in the testing-strategy skill**

The `testing-strategy` skill in Anthropic's Engineering plugin (GitHub repository anthropics/knowledge-work-plugins) does not prescribe one set of tests for every system. It lists a separate strategy for each of four component types.

| Component type | What the skill recommends |
|---|---|
| API endpoints | Unit tests for business logic, integration tests for the HTTP layer, contract tests for consumers |
| Data pipelines | Input validation, transformation correctness, idempotency tests |
| Frontend | Component tests, interaction tests, visual regression, accessibility |
| Infrastructure | Smoke tests, chaos engineering, load tests |

The API entry is the only one that pairs each test type with a target. Business logic gets unit tests, the HTTP layer gets integration tests, and the consumers that call the API are served by contract tests, which check the interface they depend on.

The data pipeline entry concerns whether inputs are validated, whether transformations are correct, and whether processing is idempotent, meaning that repeating an operation gives the same result as running it once.

Frontend has the longest list, with four items where the others have three. Besides component and interaction tests, it includes accessibility and visual regression, which looks for unintended changes in appearance.

For infrastructure, the three recommendations are smoke tests (quick checks that the basics work), chaos engineering (introducing failures on purpose to see how a system copes) and load tests (running the system under heavy demand).